**Three connector traits to confirm before building Claude sign-up**

Is the connector remote? Does it connect without Claude first showing a form, like a server URL field or a picker for regions? Does its listing always demand authentication? Offering sign-up with Claude from a connector (beta) needs a yes to each. The last question maps to a listing setting: **Authentication requirement** set to **Always required**.